**Quick one: which browser use tool calls deal with tabs, and which of them need an argument?**

The browser use tool on the Claude API (`browser_toolset_20260801`) has four tab management members, which are individual tools inside the toolset. Two take no input and two require a `tab_id`:

| Member | Input | What your application does |
| --- | --- | --- |
| `new_tab` | none | Opens a tab and makes it the active tab |
| `list_tabs` | none | Reports the tab inventory |
| `switch_tab` | `tab_id` (required) | Makes that tab the active one |
| `close_tab` | `tab_id` (required) | Closes that tab |

Because `new_tab` accepts no input, it carries no URL; loading a page is the job of `navigate`. Your application runs all four calls against its own browser automation, and nothing runs on Anthropic's side.